**Specification: a preflight linter for schemas sent to Claude 5.5 and earlier**

The linter is a Python script that inspects a structured outputs request before it reaches the Claude API. Structured outputs covers JSON output schemas and strict tools (tools marked `strict: true`). The rules below target models numbered 5.5 or lower and Claude Mythos Preview.

*Rule A: request totals.* Sum across all strict schemas in the request, never per schema. Fail above 20 strict tools, 24 optional parameters or 16 union-type parameters. Skip non-strict tools when counting tools. A pass is not a guarantee, because additional internal limits also apply.

*Rule B: property order.* Warn when an optional property precedes a required one. These models follow the listed order and can skip the optional property with no way back, even if the input holds its value.

*Rule C: case collisions.* Warn on string enum values that differ only in capitalization. These models don't guarantee the case of `enum` or `const` strings, so consumers must compare case-insensitively, and colliding values become ambiguous.

*Rule D: root references.* Fail on `"$ref": "#"` outside `$defs` and `definitions`. The API accepts it, yet Claude can't nest a value there and produces an empty or invalid one without an error.

Rules B and C look like this for a single schema object:

```python
def optional_too_early(schema):
    required = set(schema.get("required", []))
    names = list(schema.get("properties", {}))
    return [n for i, n in enumerate(names)
            if n not in required and required & set(names[i + 1:])]

def case_collision(values):
    folded = [v.casefold() for v in values]
    return len(set(folded)) < len(folded)
```